# Reference: how Claude Console storage settings map to Admin API fields in EFS

Customer-owned storage in Enterprise Frontier Safeguards (EFS, beta) can be assigned to a workspace from two places. This reference covers a Google Cloud Storage bucket and lines up the names.

| Purpose | Claude Console | Field under `inference_data_privacy` |
| --- | --- | --- |
| Bucket for Sealed Safety Data | **Sealed Safety Data storage** | `safeguards_storage` |
| Bucket for Transcripts and Safety Cases | **Safety Case and Transcript storage** | `transcripts_storage` |
| Turning Anthropic Human Review off | Happens when you save | `human_review` with type `disabled` |

**In the Console**, open the workspace's Data retention page, choose the **Enterprise Frontier Safeguards** card, pick the bucket and save. Transcripts and Safety Cases aren't sealed, so your team can read them, and one bucket can serve both settings. On Claude Models on Google Cloud (Anthropic managed), leaving **Safety Case and Transcript storage** empty makes the save fail. If that setting is missing there, contact your Anthropic account team before saving. A bucket refused at save time also calls for the account team before you connect another.

**In the Admin API**, the update is `POST /v1/organizations/workspaces/{workspace_id}`, sent after the bucket is activated. In Python:

```python
import anthropic

client = anthropic.Anthropic()

workspace = client.beta.organization.workspaces.update(
    "wrkspc_01AbCdEfGhJkLmNpQrStUvWx",
    inference_data_privacy={
        "safeguards_storage": {
            "type": "external",
            "external_storage_id": "estrg_01SDCCSbTxrXDpWc1phhtcfK",
        },
        "human_review": {"type": "disabled"},
    },
    betas=["efs-2026-10-01"],
)
```

The two routes differ on review: attaching alone leaves Anthropic Human Review as it was, so the request disables it explicitly. To route Transcripts and Safety Cases to the bucket too, add `transcripts_storage` with type `external` and the same External Storage `id` to this same request.

The bucket's status moves to `active`, yet the change isn't immediate. Confirm that objects arrive before sending traffic that must be stored in the bucket.